The IAM roles for Transcripts and Safety Cases on a customer's own bucket can be failing while Anthropic's routine check still passes. That routine check runs once a day in the Enterprise Frontier Safeguards beta, on every customer-owned storage bucket that is used by a workspace or shows as **Draining** (formerly used, now unused). It is the daily check, and it comes in addition to the check Anthropic runs before a workspace's first use of a bucket.